**Who can see a chat artifact I share on our Team plan?**

*I'm new to Claude. I made a little calculator in a chat, clicked "Share," then "Share & copy link." Can whoever I send that link to open it?*

No, the audience is narrower than that. An artifact that offers "Share & copy link" is a legacy artifact, meaning one made in a chat, and on Claude Team and Enterprise plans that link opens only for users in your organization. They have to be signed in to Claude with their Team or Enterprise account when they follow it. One more condition can apply: if you built the calculator inside a project, the person opening it needs access to that project as well.